**Is there a way to ask about my LogRocket data from Claude Code?**

Yes. The Claude plugin marketplace lists a LogRocket plugin that connects Claude Code to LogRocket. Once connected, you can query four kinds of LogRocket data using natural language: session replays, metrics, issues and user behavior. You phrase a request as an ordinary sentence rather than calling a tool by name. The listing offers "What are the top issues affecting users this week?" as one such request, and Claude Code answers it through the plugin's connection to LogRocket.